**Q: Smoke test passes without `anthropic-version`, so we're fine?**

Our health check calls one Claude Compliance API endpoint with no version header and sees no header error. I take that as proof the header is optional.

**A:** It proves nothing about other endpoints. Only some of them, such as the Security posture endpoint, answer an omitted header with `anthropic-version: header is required`. A bad value is handled more strictly: every endpoint refuses one that is empty or isn't an available version, and repeats what you sent:

```text
anthropic-version: "2026-10" is not a valid version
```

Both responses are 400 `invalid_request_error`. Set `anthropic-version` to an available API version on every request, the health check included, and neither error appears.